A security architect named Wen is reviewing Claude for a manufacturer on an Enterprise plan. The company has linked outside tools to Claude, and Wen asks where the rules on those tools are applied once a conversation starts running code in its own virtual machine.

The answer is connector policies, configured in Organization settings. They come as Blocked, Needs approval, and per-role restrictions. In the new unified Claude experience, shown to admins as Chat and Cowork unified, agentic work happens in an isolated cloud sandbox, but the policies don't live there. Anthropic enforces them outside the sandbox, and the enforcement happens on every connector call.

Wen can mark one tool Blocked, set another to Needs approval, and restrict others by role. Connector settings are among those to review before turning the experience on.